Why would a union still fail with a 400 error after its `oneOf` was swapped out? In Claude structured outputs, one cause is a sibling keyword:

```json
{
  "type": "string",
  "anyOf": [{ "format": "ipv4" }, { "format": "ipv6" }]
}
```

Putting `type` inside each branch removes the sibling:

```json
{
  "anyOf": [
    { "type": "string", "format": "ipv4" },
    { "type": "string", "format": "ipv6" }
  ]
}
```

The supported union keyword is `anyOf`, which tolerates `description` or `title` next to it but not `type` or `properties`. Negation with `not` is rejected too. Claude 5.5 and earlier models vary in some rules.